# Read-only organization resources in the Anthropic Go SDK: Academy and Connectors

The Anthropic Go SDK (anthropic-sdk-go) groups several organization-level resources under `client.Beta.Organization`. Five of them are Academy, Connectors, ConnectorRequests, ConnectorRequestBlocks and TelemetryDestinations. All five are beta. Each of their methods accepts a `context.Context` as its first argument and sends its request to a path beginning with `/v1/organizations/`. Two of the five, Academy and Connectors, only read data.

**Academy enrollments.** A single method exists for enrollments. `client.Beta.Organization.Academy.Enrollments.List` takes an `anthropic.BetaOrganizationAcademyEnrollmentListParams` value, calls GET /v1/organizations/academy/enrollments, and returns `*pagination.PageCursor[anthropic.BetaAcademyEnrollment]` along with an error. Because List stands alone, there is no method for fetching one enrollment by ID.

**Connectors.** The `Connectors` resource has two methods of its own. `Get` takes a `connectorID` string and `anthropic.BetaOrganizationConnectorGetParams`, calls GET /v1/organizations/connectors/{connector_id}, and yields one `*anthropic.BetaConnector`. `List` takes `anthropic.BetaOrganizationConnectorListParams`, calls GET /v1/organizations/connectors, and yields `*pagination.PageCursor[anthropic.BetaConnector]`. Neither method creates, changes or deletes a connector.

**Roles on a connector.** Nested below Connectors is `RBACRoles`, whose `List` method returns the RBAC roles for one connector. It needs the same `connectorID` that `Connectors.Get` uses, and it calls GET /v1/organizations/connectors/{connector_id}/rbac_roles.

```go
// getParams:  anthropic.BetaOrganizationConnectorGetParams
// roleParams: anthropic.BetaOrganizationConnectorRBACRoleListParams
connector, err := client.Beta.Organization.Connectors.Get(ctx, connectorID, getParams)
if err != nil {
	return err
}
roles, err := client.Beta.Organization.Connectors.RBACRoles.List(ctx, connectorID, roleParams)
if err != nil {
	return err
}
```

After these calls, `connector` is an `*anthropic.BetaConnector` and `roles` is a `*pagination.PageCursor[anthropic.BetaConnectorRBACRole]`.